**Can the tool result text act as a gate?**

*My backup check is async on `claude-sonnet-5-6`. If its running result says "don't drop the table until this passes", is that enough protection?*

No. With async tools on the Messages API, you answer a slow call with `status: "running"`, and `claude-sonnet-5-6`, like the other supported models, keeps working while that call runs. It can call a risky tool before an approval or a check has passed. Put the rule in your own code: your handler for the drop tool should refuse to act until your application has recorded a passing backup check. Don't rely on Claude's reading of a tool result. Safe handling of tool output matters most for risky steps, such as a deploy or a payment.